**Q: Our managed MCP allow and deny lists cover everything in Claude Desktop automatically, Chat included, correct?**

Not by default. Claude Desktop v5.1231.0 or later checks the servers in a user's `claude_desktop_config.json`, along with desktop extensions, against your managed `allowedMcpServers` (permitted servers) and `deniedMcpServers` (blocked servers) lists in local Code tab sessions. Chat and Cowork are left out of that default check. The managed setting `desktopMcpServersListScope` can extend the check of `claude_desktop_config.json` servers to Chat and Cowork.

Timing matters too when the lists arrive as server-managed settings. If a session begins before Claude Desktop has fetched those lists, it can end up with servers that the lists would block.